Common Room's connector for Claude has 14 tools on its Claude marketplace listing. Beyond those named for the catalog, objects, feedback and segments, the list ends with these seven, shown in the order in which they appear:

```
commonroom_list_action_destinations
commonroom_get_message_drafts
commonroom_enroll_in_sequence
commonroom_push_contacts
commonroom_list_action_logs
commonroom_list_workflows
commonroom_query_analytics
```

Each name carries the `commonroom_` prefix that all of the connector's tools share.